**Q: Does the `fallbacks` parameter work when I call Claude through Amazon Bedrock?**

It doesn't on `bedrock-mantle`, the endpoint where Claude in Amazon Bedrock serves the Messages API. The `fallbacks` parameter is how you request server-side fallback, and server-side fallback is among the features this endpoint does not support.

The replacement is the client-side fallback pattern, in which the fallback is handled on your side, in the client. When you migrate an application to `bedrock-mantle`, remove its reliance on `fallbacks` and adopt client-side fallback in its place.